For an all-hands meeting, a chief of staff wants the ten most-used Claude add-ons, and the IT team wants the least-used ones to consider retiring.

Get Plugin Usage (`GET /v1/organizations/analytics/plugins`, beta organization analytics in the Claude API) handles both through `order`, which is `asc` or `desc`. It applies to `order_by`, or to the default sort field, `plugin_name`, when `order_by` is omitted. The default direction is `asc` for that sort column and `desc` when `order_by` names a metric, which gives a top-N ranking with no extra parameter:

```
GET /v1/organizations/analytics/plugins?date=2026-05-19&order_by=invocation_count&limit=10
```

Adding `order=asc` reverses it for IT. Sending `order` without `order_by` returns 400 if the request also groups results or filters on `product`, `rbac_group_id` or `user_id`.